**When the replay probe's re-measure means something**

The replay probe replays test conversations against the Claude API and counts `thinking` blocks dropped by the preserved-thinking check on models such as Claude Fable 5.2. Its drop count cannot move while any history edit remains on a conversation's first-break pair, the requests where the first break occurs. A probe run after one correct fix therefore shows the same breaks, and that is no reason to revert. Use the probe for the end-to-end re-measure only after every attribution line, one per edit as printed by `prefix_diff.py`, is gone from that pair.